**Claude following an incident channel in Slack without being asked**

Suppose a Slack conversation depends on a public incident channel. Until September 15, 2026, Claude would watch that other channel only if someone requested it. The change published that day with Claude Code 2.1.273 let Claude start watching by its own initiative, and it was described for channels that are both related and public. The product that changed was Claude Tag.